**A fallback model answered and the reply looks perfectly fine. Why can't I use its `id` as `previous_message_id`?**

Because the API never stored that turn. A message thread on the Claude API (beta) keeps a conversation on the server, and it keeps a single model. When server-side fallback has a different model write the reply, the turn isn't saved to the thread. The response still reaches you normally and you can use its content, but its `id` isn't a point you can continue from. A continue request that names it returns a 404 error with the code `thread_not_found`. To carry on, send the whole conversation, with that reply and your next message, in a new create request.